**`/model` and the prompt cache in Claude Code**

The `/model` command changes which model a Claude Code session uses. Prompt caching lets the API reuse conversation content it has already processed, but every model keeps a cache of its own. After a switch with `/model`, the next request therefore reads the entire conversation history and gets no cache hits, although nothing in that history has changed. That first turn on the new model is slower and more expensive, and the new prefix is cached once it completes.